**`search_result` blocks and `citations` in user messages**

A `search_result` block in a `user` message contains `text` blocks, and Claude API version `2026-10-21` applies its citation rule to them too: a non-empty `citations` array on any `text` block in a `user` message returns a 400 error. Remove the array. The setting that turns citations on for a search result or document is separate and still accepted:

```json
"citations": {"enabled": true}
```

`text` blocks in `assistant` messages may keep their citations.